**Three tunnel services from two images**

Only two images are needed for the three tunnel stack services in a programmatic-access Docker Compose install of Claude Platform MCP tunnels, a research preview. One is `cloudflare/cloudflared`, used by the `cloudflared` service. The other, `us-docker.pkg.dev/anthropic-public-registry/images/mcp-proxy`, serves twice, and both images are pinned by SHA-256 digest. In one role it is the `mcp-proxy` service. In the other, its entrypoint is replaced with `/setup`, it runs `init --api-url=https://api.anthropic.com --output=dir:/data --token-version=1`, and it sits under `profiles: ["setup"]`. That second role is the `setup` service.